Subscribers on Pro, Max or Team Premium who were using Sonnet 4.5 in Claude Code were moved to Sonnet 4.6 automatically with the March 5, 2026 release, version 2.1.69. Sessions also became identifiable by the latest prompt a user had sent, not the opening one, which fixed some entries that had been titled only `(session)`. That display change applied to the picker opened by `/resume`.